**Is "Size" in the lead-finder prospect list always a headcount?**

Not always. For the XLSX prospect list, the output template of the lead-finder skill in Anthropic's Small Business plugin allows "Size" to be given as employees, locations, or a revenue band. Two other descriptive columns have set formats as well. "Location" gives the city and the distance from the business owner, so it is relative to the person who asked for the list. "Contact" gives a name and title, or the word "unknown" when no person has been identified.